Two colleagues at a wedding-planning app disagree about how busy one Claude API key was in September. One sees thousands of requests and the other sees nothing, although both pasted the same key ID.

They used different filters of the Usage and Cost Analytics API (beta, header `anthropic-beta: analytics-usage-cost-2026-08-24`). `api_key_ids[]` asks what a key authenticated, whichever identity gets the attribution. `actor_ids[]` asks what was attributed to the key itself. Their key is a service account key, so its requests name the linked service account as the actor, and the actor filter finds nothing under the key's ID.

```text
api_key_ids[]=apikey_01Rj2N8SVvo6BePZj99NhmiT
actor_ids[]=apikey_01Rj2N8SVvo6BePZj99NhmiT
```

The first line answers "how much went through this key?" in a Claude Console organization. Adding an empty entry brings in usage made without any API key as well:

```text
api_key_ids[]=apikey_01Rj2N8SVvo6BePZj99NhmiT&api_key_ids[]=
```